Maybe your codes are maintained in a separate system and claude.ai needs to mirror it, or you have more projects than anyone could label manually in claude.ai. You might also want several projects rolled into one figure, or need to charge Claude costs back to a client-matter number, a cost center or another code. For a Claude Enterprise organization, each of these needs points to project tags, the beta labels such as `cost_code` set to `CC-4410` that go on claude.ai projects.